# Troubleshooting: Claude for M365 traces or logs are missing from a custom collector

**Symptom.** An organization has pointed the Claude for M365 add-in at its own OpenTelemetry collector, and traces or logs are absent or have gaps.

**Normal routing.** While the collector's settings are loaded, traces and logs go to that collector alone. Metrics continue to go to Anthropic.

**Cause 1: the settings were not loaded.** For a collector set in the claude.ai admin console, traces and logs go to Anthropic until the collector has loaded. They also go there after a read of it fails, until a later read succeeds. During those periods they pass through the allowlist filter, which drops every field not on an allowlist.

**Cause 2: the address was refused.** Once the add-in has loaded a collector address that it refuses, it sends traces and logs nowhere. The collector gets none, and Anthropic gets none. Metrics are unaffected. Check the format of the address.

**Cause 3: only crash log records are missing.** A crash log record travels with the add-in's other logs and holds the error type, any HTTP status, the code location, the add-in's version, and a session ID, without the error text. It has its own conditions:

- With a Claude account sign-in, it is sent only when the organization's settings have loaded and allow third-party analytics.
- In a third-party platform deployment, it is sent unless the add-in is managed from the Enterprise Admin Console.

**Not a cause.** With a Claude account sign-in, the add-in can also send traces with fewer fields to `api.anthropic.com`, using the user's Claude account token. That happens only when the organization's loaded settings name no custom collector and Anthropic's records show the organization is not HIPAA-regulated. Claude for Government never sends them.